**Q: We build our Windows machines from a disk image that already has Claude Desktop configured with an API key typed in. Users now can't start sessions. What do they need to do?**

Each user has to enter the API key again in the in-app configuration window and then restart the app. Claude Desktop on third-party (3P) can decrypt an encrypted saved key only through the secure storage of the OS account that saved it. Re-entry is needed whenever the application-data directory is copied or restored to another device or another OS user account without that secure storage, for example by a setup script, disk image, or profile template.

Windows profile changes call for the same fix: the profile is rebuilt, it roams without the user's DPAPI keys, or it belongs to a local account whose password an administrator reset.